**What runs ahead of a tool call in the Carta Investors plugin**

Besides its skills for investor data, performance benchmarks, regulatory reporting, annual general meeting (AGM) decks and brand extraction, the Carta Investors plugin for Claude contains a component that executes before a tool call is made. That component is a hook, and its name is `PreToolUse`.